HIPAA readiness on the Claude API stands on its own and does not have to be paired with zero data retention (ZDR). Anthropic designed HIPAA-ready API access as an alternative to ZDR for organizations that handle protected health information (PHI). Once it is enabled, the organization can use the supported API features while keeping the privacy and security protections that HIPAA requires. Only supported features are covered, so PHI should stay out of any feature that is not HIPAA eligible.